The mock-up for a neighbourhood newsletter tool shows a table of weekend events with a small footnote beside every row. The developer plans to have Claude Opus 5.6 look the events up online and return them as JSON, with the footnotes filled from citation data.

The table is achievable, but those footnotes are not. On Claude Opus 5.6 and Claude Sonnet 5.6, web search works in a Claude API request that uses structured outputs (`output_config.format`), but the JSON carries no citations. Turning on the citations feature is no way around it, because pairing citations with structured outputs returns a 400 error.

To read the events, call `messages.create()` and, at `stop_reason: "end_turn"`, parse the last `text` block. In Python and TypeScript, `messages.parse()` reads the first `text` block, which makes it unsuitable for requests with server tools.